To see an agent's whole reply to a prompt, a Java client of Claude Managed Agents has to be listening before the prompt goes out. A session's event stream starts at the moment it is opened and does not carry earlier events, so a client that sends first can miss the start of the agent's work. The order in the Anthropic Java SDK's beta API is stream first, message second: `streamStreaming(session.id())` opens the `try`, and `send` follows within it.

```java
try (var stream = client.beta().sessions().events().streamStreaming(session.id())) {
    var message = BetaManagedAgentsUserMessageEventParams.builder()
        .addTextContent("Summarize the repo README")
        .build();
    client.beta().sessions().events().send(session.id(),
        EventSendParams.builder().addEvent(message).build());
}
```